**Q: I'm starting out with the Claude API and my prompts run long. Is there one part I should polish more than the rest?**

Spend your effort on the opening line. Anthropic's "Building with the Claude API" course on Claude Academy calls the first line of a prompt the most important part of the entire request. A prompt is the text you send to Claude, and its first line sets the stage for everything that comes after it. According to the course, getting that line right can dramatically improve your results. When you revise a long prompt, read the first line on its own and check whether it already tells Claude what the job is.